**Can a sandboxed command see inside `AppData`?**

A sandboxed command on Windows can list `AppData`, `AppData\Roaming`, `AppData\Local` and `AppData\Local\Microsoft` and pass through them, yet it cannot read their other files. The same holds for the profile directory and for any directory lying on the route to a path that is either listed as readable or excluded. This list-and-pass-through access is part of the user-profile read grant in Anthropic Sandbox Runtime (srt), whose Windows support is in alpha.